Feature controllers are one of the core layers of the Zoom Meeting SDK's Electron wrapper, as the Zoom plugin's Meeting SDK Electron architecture guide describes it. The guide, kept in Anthropic's knowledge-work-plugins GitHub repository, says they cover audio, video, participants, recording, share and chat, and it ends the list with "etc.", so those six areas are examples and not the full set. Settings service/controllers are listed as a separate layer.